**Session budget: the spending cap for one Claude Managed Agents session**

A session budget belongs to Claude Managed Agents and limits the money that one session may spend. The limit is a hard dollar cap, and its amount is given in cents, so "500" means $5. Anthropic groups session budgets with output caps among the tradeoff levers, the controls that exchange cost for intelligence. A session budget is a different control from the workspace spend limit, which acts as the backstop for every cost lever on the Claude Platform. Details are at platform.claude.com/docs/en/managed-agents/budgets.